**Version header on the external keys list call**

*A teammate insists that listing external keys through the Claude API requires an `anthropic-version` header. Is that true, and what value would I even put in it?*

For the List External Keys endpoint, `GET /v1/organizations/external_keys`, the `anthropic-version` header is an optional string, so your teammate is mistaken about it being required here. When Anthropic's API reference demonstrates this call, it does send the header, with the value `2026-10-21`. The same value appears in its requests for the Claude API, Claude Platform on AWS and Google Cloud (Anthropic managed).

```bash
curl https://api.anthropic.com/v1/organizations/external_keys \
    -H 'anthropic-version: 2026-10-21' \
    -H "Authorization: Bearer $ANTHROPIC_API_KEY"
```